**When Claude Code cannot update itself**

An auto-update failure in Claude Code can be handled in either of two ways, according to `troubleshooting.md` in Anthropic's `claude-code-monitoring-guide` repository. A user can repair npm permissions by switching to a user-writable prefix, which is the same `~/.npm-global` fix the guide gives for permission errors on Linux. Alternatively, the user can turn the auto-updater off, and the variable that does so is `DISABLE_AUTOUPDATER`:

```bash
export DISABLE_AUTOUPDATER=1
```